# Acceptance test: proving that Inference hooks refuse a file

**Purpose.** Confirm that the beta file checks in Inference hooks, for a Claude Enterprise organization, actually refuse a file that its AI security server's rules deny.

**Preconditions**

- The server's trial records have been reviewed and look correct.
- The trial has ended: **Mode** is restored to the value noted before shadow mode, or, for a trial that kept its **Mode**, the server now returns real verdicts.
- About a minute has passed since enforcement began.

**Picking the test file**

- It must be one the rules deny.
- It should not be plain text or code, because those might get no file check. A file check doesn't cover every upload.
- Keep it under **Largest file size (MB)** so the rule is tested rather than the size limit. That setting is a whole number between 1 and 30, 30 by default, with 1 MB equal to 1,048,576 bytes. It can be lowered but never set above 30, it is editable even with **Check files** off, and it applies only to covered files.

**Procedure.** Upload the file in a chat on claude.ai.

**Pass criteria.** Both must hold: the upload is refused, and the server's records contain the deny.

**On failure,** inspect each item:

| Item | Question to ask |
| --- | --- |
| **Recent errors** | Are any listed? |
| Server rules | Do they deny this file? |
| **Enforce verdicts** | Is it on? |
| **Mode** | Is it still **Shadow mode**? |
| **Requests inspected (%)** | Could the upload have been unsampled? |
| **Who is inspected** | Is the tester included? |